The "Lines of code" view is an option on two charts in the Claude Code analytics dashboard for Claude for Teams and Claude for Enterprise: "PRs with Claude Code" and "Leaderboard". Selecting it makes the chart count lines of code in place of pull requests. These charts are present when contribution metrics, which are in public beta and use GitHub integration, are enabled.